**`AgentCoreBedrockInvokePolicy` and the inference profile mismatch**

`AgentCoreBedrockInvokePolicy` is the CDK-generated IAM policy for Bedrock model calls in `anthropics/riv2025-long-horizon-coding-agent-demo`. It allowed only this resource:

```
arn:aws:bedrock:<REGION>::foundation-model/anthropic.*
```

The demo's default model, `us.anthropic.claude-opus-4-6-v1`, is a cross-region inference profile whose ARN prefix is `us.anthropic.*`, and the wildcard `anthropic.*` does not match it. As a result `InvokeModel` calls failed silently with access denied. CloudWatch Logs permissions were missing too, so no error was ever visible. LEARNINGS.md calls this the primary cause of the first session producing zero code.